Anthropic's pre-launch survey for Claude for Small Business, a Claude Cowork plugin, covered 503 small business decision-makers and found data security to be the most-cited barrier to AI adoption. Lina Ochman wrote on September 10, 2026 that questions about data privacy, security and governance were the first asked at every Claude SMB Tour stop. She added that, in Anthropic's product data, owners confident enough to connect their tools get far more value, and adoption stalls when there is doubt.